Kenji, a research assistant in a marine biology lab, keeps his Claude conversations inside a project. He has a connector that supports tasks, yet he can't get a slow tool job to run in the background from one of the project's threads.

The location is the issue. Background MCP tasks, in which an MCP tool call starts a long-running job and Claude collects the result when it's ready, have stated limits. The Claude changelog says that for now they don't work in some places, including project threads, incognito chats, and Claude Code's cloud scheduled tasks. That list names examples, so other places may be affected too.

Switching to an incognito chat or a cloud scheduled task wouldn't help Kenji. The changelog names new chats in the unified Claude experience and Claude Code on the web as places where background tasks work.